Every morning, an agent built with Managed Agents on Claude Platform tidies a school district's bus-route spreadsheet. The work is simple, and the developer has spent an hour searching the agent's settings for a switch that stops Claude from reasoning before it acts.

There is no such switch. In Managed Agents, thinking is always on. Turning it off exists only on the Messages API, where a request sets `thinking.type` to `"disabled"` or `"between_tools"` on a model that accepts one of those values.

The control that Managed Agents does offer is effort, the setting to lower for faster or cheaper responses. The developer should lower effort on the agent's model. That targets the speed and cost she cares about, and Claude can still think on a morning when the spreadsheet contains something hard to untangle.